**Cloudflare, Daytona, Modal, and Vercel as sandbox providers**

A customer who wants someone else to handle compute and isolation for an agent's tool sandbox can hand that work to a managed provider such as Cloudflare, Daytona, Modal, or Vercel. Operating the sandbox on the customer's own infrastructure is the other choice. Both routes belong to self-hosted sandboxes in Claude Managed Agents, a public beta feature from Anthropic dated May 19, 2026, in which tools execute in a sandbox under the customer's control.